A new research coordinator at a university hospital keeps hearing that an outside visitor will come to check the trial's files, and she wants to know what that visit is meant to accomplish. The NIH/FDA Phase 2 and 3 clinical trial protocol template, bundled with the clinical-trial-protocol skill in Anthropic's healthcare GitHub repository, answers this in Section 10.1.7, Clinical Monitoring. It gives site monitoring three purposes. The first is protecting the rights and well-being of trial participants. The second is ensuring that reported trial data are accurate, complete and verifiable. The third is confirming that the trial is conducted in compliance with the currently approved protocol and its amendments, with ICH GCP (International Conference on Harmonisation Good Clinical Practice), and with applicable regulatory requirements. Both of the template's example texts for 10.1.7 open with this same statement of purpose.